Checking the status of a transfer task is the one API that separates Zoom's two classic OAuth scopes for reading clips: it is associated with `clips:read:admin` and not with `clips:read`. Everything else is shared, namely listing all clips, getting or downloading a clip, listing its comments and getting its collaborators. That makes six APIs for the admin scope and five for the other, per the `classic-scopes.md` reference in the Zoom plugin for Claude in anthropics/knowledge-work-plugins.